**Code review question: a teammate wants to pull in a backoff crate around `client.messages().create(...)` because "the Anthropic Rust SDK is only a beta and surely doesn't retry." True?**

No. The official Rust SDK for the Claude API (the `anthropic` crate, version 0.1.0 onward) is in beta, but it retries failed requests itself. A plain call already has that behavior:

```rust
let message = client.messages().create(&params).await?;
```

Your code still has to deal with a call that ends in an error. For that, match on the `CallError` variant and, for API errors, on `kind()`: for example `CallError::Api` with `ApiErrorKind::RateLimit`, or `CallError::Timeout`. Check the installed version as well, since `anthropic` 0.0.x is a community crate with a different interface, not the official SDK.